**Visualizations for grant officers in Claude**

Grant officers are one of the stakeholder groups a nonprofit may choose as the primary audience for program data visualizations built with Claude. What they need is evaluation data and sustainability metrics, so a dashboard or deck prepared for them should emphasize those two areas. This differs from material for staff and volunteers, who respond to program performance and participant feedback. Decide on the grant officer audience before finalizing the visuals, and tell Claude so that it can set the emphasis accordingly.